The path `/v1/vaults/{vault_id}/credentials/{credential_id}/mcp_oauth_validate` accepts a `POST` request and diagnoses why a stored OAuth credential failed to refresh in Claude Managed Agents. Two identifiers go in the URL: the ID of the vault (the collection of credentials belonging to one end user) and the ID of the `mcp_oauth` credential inside it. The response is an object whose `type` is `vault_credential_validation`. Vaults are in beta, and the required beta header is `managed-agents-2026-04-01`.

```
POST /v1/vaults/{vault_id}/credentials/{credential_id}/mcp_oauth_validate
```